# Questions and answers: large files and connectors in Claude Code 2.1.359

All answers refer to changes released on January 5, 2027. Connectors are the links through which Claude uses tools in other services.

**Can Claude read a 25 MB, 8-page PDF in Claude Desktop?**
That file is over 20 MB and has no more than 10 pages, which is the class of PDF that the release improved. With an organization's own model provider or server, Claude Desktop, chats included, was changed so that Claude sees the pages at the first read and gets their text as well.

**Can I share a long video with Claude in Slack?**
Claude Tag, which is Claude in Slack, gained better large file support. Claude became able, usually, to download much bigger files such as long videos instead of asking for a smaller version.

**I edited a Slack channel's memory in the middle of a thread. Will Claude notice?**
Often, though sometimes after a delay. Claude Tag was improved to tell Claude to reread changed memory, which lowers the chance that it follows notes that are outdated or removed.

**Why did a connector tool run without a prompt in Claude Desktop?**
In auto mode with an organization's own provider or server, and within a plan that Claude starts, connector tools that you already allowed were changed to run once auto mode's check is done, with no prompt.

**Claude created a scheduled task on the web without its connectors. What now?**
Look for a card. In Claude Code on the web, one often offers to add the connectors that Claude wanted. Notifications were also extended to tell you when a setting, such as an admin turning off scheduled tasks, keeps your task from running.